**Changing "30 days" to "60 days" as a tracked change**

Two ways of making the same small edit appear in Anthropic's docx skill in claude-agent-sdk-demos. The first replaces the entire sentence; the second touches only the number:

```python
# BAD - Replaces entire sentence
'<w:del><w:r><w:delText>The term is 30 days.</w:delText></w:r></w:del><w:ins><w:r><w:t>The term is 60 days.</w:t></w:r></w:ins>'

# GOOD - Only marks what changed, preserves original <w:r> for unchanged text
'<w:r w:rsidR="00AB12CD"><w:t>The term is </w:t></w:r><w:del><w:r><w:delText>30</w:delText></w:r></w:del><w:ins><w:r><w:t>60</w:t></w:r></w:ins><w:r w:rsidR="00AB12CD"><w:t> days.</w:t></w:r>'
```

In the good version, the runs on either side keep their `w:rsidR` attribute. Claude is told to achieve this by pulling the `<w:r>` element from the original Word document and reusing it, which preserves the run's RSID.